A project manager has watched his team add an assistant to a few steps of their work, yet the overall process still looks the way it did before. He wonders whether anyone has rebuilt a development process from the assumption that AI will be there, and whether a practitioner has talked through how.

A Code with Claude session on CyberAgent addresses this. Its speaker is the tech lead of MG-DX, who shares how they redesigned their development process around AI as a default assumption. The session description presents this as a redesign of the process itself, which is the change the manager is considering. The same description says CyberAgent adopted AI agents, including Claude Code, across the organization without top-down mandates, so the redesign is told within a company where engineers choose for themselves.